**Deciding how much to test a new prompt**

With a first draft of a Claude prompt in hand, the next decision is how much testing to do. The lightest choice is a single trial followed by acceptance. A middle choice is several trials plus small fixes for one or two corner cases. The most thorough choice scores the prompt and lets that objective data guide revisions, and this last route is the evaluation pipeline. These are typically the three options available.